`/fix-cyclic-deps` and `/fix-pseudo-modules` are the skills that the UI5 Modernization plugin lists for module dependency resolution. `/fix-manifest-json` and `/fix-component-async` are its skills for manifest and component modernization. The plugin, found in the claude.com marketplace, modernizes SAPUI5 and OpenUI5 applications, and these four belong to its 19 fix skills that target specific UI5 linter rule categories.